**Q: Does "sonnet 5" work like a semver range, where I get the highest 5.x automatically? Same question for "opus 5".**

No, a bare major version names its own Claude model. "Sonnet 5" is `claude-sonnet-5` and "opus 5" is `claude-opus-5`, and neither stands for the newest release in its family. The point releases are separate models with separate IDs:

| Version | Opus | Sonnet |
|---|---|---|
| 5 | `claude-opus-5` | `claude-sonnet-5` |
| 5.5 | `claude-opus-5-5` | `claude-sonnet-5-5` |
| 5.6 | `claude-opus-5-6` | `claude-sonnet-5-6` |

To get Claude Opus 5.6 or Claude Sonnet 5.6, ask for it by its own ID. The family names with no version at all do resolve to 5.6: "opus" means `claude-opus-5-6` and "sonnet" means `claude-sonnet-5-6`.